**Design note: a reporting skill for Cowork, Excel, and PowerPoint**

*Goal.* Build one custom skill, a packaged workflow uploaded to Claude, that produces our monthly research report and is used in Cowork and in the Claude for Excel and Claude for PowerPoint add-ins.

*Output will vary by surface.* Claude fits a skill to the place it is working. A research skill like ours may come out as a Word document in Cowork and as detailed data breakdowns in Excel. We should not assume equal results everywhere, because some skills may work better on one surface than on others. We will test in each app.

*Cross-app use.* Users who let Claude work across apps allow it to orchestrate another app to apply the skill. Our tests should include a run with that permission and a run without it.

*Templates.* Where layout has to be consistent, we will build the skill with specific template files. Claude for Excel and Claude for PowerPoint can load a skill's Excel or PowerPoint template exactly into the file the user has open. We will include one workbook template and one slide template.

*Packaging constraints.* The skill folder is uploaded as a ZIP file, and the design should avoid the common upload failures:

| Failure | Our precaution |
|---|---|
| ZIP file exceeds size limits | Keep both templates lean |
| Folder name differs from skill name | Use the same name for both |
| Required skill.md file is missing | Confirm it is in the folder before zipping |
| Invalid characters in name or description | Check both fields if an upload is rejected |